**Our web backend already authenticates as our confidential Claude OAuth app. Now the connector's auth server joins in. Anything extra?**

Yes, two things. First, the connector's authorization server needs its own way to authenticate as the app. A client secret works, and so do client assertions from AWS, Google Cloud or Kubernetes. Second, set up the app's client authentication so that it accepts the authorization server too. Both steps apply because the app is a confidential client. Keep using the same OAuth app for the product and the connector, since a second app would give each person a different `sub`. Signing in with Claude is a Beta Service, so the details can change during the beta.